**Connect storage dialog: two additions for a customer's bucket**

The **Connect storage** dialog box in the Claude Console asks for two more things when the Enterprise Frontier Safeguards (EFS) bucket belongs to a customer and not to your own organization. First, select **Use this storage destination exclusively for one of your customers** and choose that customer's user profile, which can't be added later. Second, when you reach **Create in AWS** for Amazon S3 or **Create in Google Cloud** for Google Cloud Storage, give your customer what the step shows.